**`stop_reason` handling before production**

`stop_reason` tells a Claude API program why a response ended. A minimal hand-written Python tool loop tests it against a single value:

```python
if response.stop_reason != "tool_use":
    break
```

That check treats every other value the same way. Before production, handle the remaining stop reasons explicitly, `max_tokens` among them. Also set a limit on how many requests one turn may make, where a turn is the series of requests that answers one user question.